Hard-coded sign-in details have crept into a crop-advisory app for farmers: an `if` statement picks one set of Anthropic IDs for testing and another for production, so every ID change means a release. The app uses Workload Identity Federation (WIF) on Claude Platform, trading a JWT from its identity provider for a short-lived Anthropic token.

A configuration profile removes the branch. It is a named configuration file that the Claude SDK and the `ant` CLI both read. The developer writes one file per environment at `<config_dir>/configs/<profile>.json`, builds them into the container image, and selects one at run time:

```bash
export ANTHROPIC_PROFILE=staging-profile
```

The code is identical in both environments. If the named profile is missing, the SDK reports an error instead of trying another credential source. `ANTHROPIC_API_KEY` and `ANTHROPIC_AUTH_TOKEN` rank above the profile, so they should be unset.